A plant analyst is building a dashboard for how long it takes to go from bad parts reaching a customer to asking another vendor for a price. He assumes a start time and an end time will do.

Chain 5 of Anthropic's claude-for-manufacturing plugin, "supplier-caused escape to alternate source", uses three timestamps, not two. The first, `escape_detected_at`, is stamped by `ncr-writeup`, carried forward from `ncr.md` onto the supplier-caused flag, and opens the window; it is required when `escape_occurred`, meaning nonconforming parts reached a customer. The middle one, `determination_made_at`, is required and is stamped by `root-cause-capa` when the flag is raised. The last, `rfq_issued_at`, marks the request for quote; `supplier-quote-request` records it in its own sourcing record, closing the window there. His dashboard needs all three.